One breadth pass gets through more of a long tail than ten rounds of the serial loop. Both are ways of hill-climbing a Claude-powered app on a fixed eval. The serial loop makes one change per round, while the breadth pass drafts minimal coverage for all uncovered dimensions in parallel and applies it at once. The comparison applies when the remaining failures form a long tail: around a dozen dimensions, each costing two or fewer cases, with no coverage in the artifact being tuned.